**EFS and health data**

A workspace that uses Enterprise Frontier Safeguards (EFS, beta) on Claude Platform on AWS must never receive protected health information (PHI). EFS isn't a HIPAA-eligible service, and your Business Associate Agreement (BAA) doesn't cover it. Put PHI workloads in a separate organization that has HIPAA readiness turned on. HIPAA readiness itself needs a BAA with Anthropic, and having that BAA rules out EFS on two other platforms.